# Retrospective: four Claude API cost changes that a warranty-claims team set aside

A team running a Claude agent for warranty claims considered four changes, rejected each one, and recorded why.

**Moving the warranty handbook behind a tool.** A large reference document can sit behind a tool or skill when each call needs only a section. Here the eval, a scored set of real claims, showed misses on cases that hinged on rules the model had to go looking for. That result rules the lever out, as does needing most of the document on each call.

**Tool search with `defer_loading`.** This lever targets many or heavy tool schemas. The agent's schemas fell under roughly 10K tokens, where the search step is overhead.

**Flattening the loop for the Batch API.** Pre-fetching what the tools would return can turn a tool loop into one batchable request. The agent chose each lookup based on the previous result, so flattening changed how the model reasoned.

**The advisor tool on a cheaper driver.** Claims were mostly routine with a few hard ones, which is the traffic this pattern suits. However, no cheap signal marked a claim as hard, so the cheaper driver model would have had to recognize by itself when to consult the advisor.

**The plan adopted instead.** Thinking and tool calls dominated the spend, and the eval had headroom above the quality bar. The team will lower `effort` first, then check for a newer model in the current tier, and then drop a tier and re-sweep `effort`. Since every such step is a direct capability trade, each notch is tested against the eval before the next.